The inventory-planner skill in Anthropic's Small Business plugin supports CSV input, in two files or one, as a first-class mode. The sales history file has one row per sale or per item-day:

```
sku, date, units_sold
```

The stock file has these columns:

```
sku, name, on_hand, unit_cost, vendor, lead_time_days, on_order
```

Claude accepts whatever column names the owner's system produced and maps them, then reports the mapping back so that a wrong guess is caught before it becomes a purchase order.